Besides its trade, wallet, Smart Money and forecast tools, the Polywhaler plugin for Claude includes these market and other tools:

```
list_markets
list_crypto_markets
list_outcomes
list_insider_events
list_oracle_editions
get_black_swan_status
get_active_methodology
get_usage
```

Polywhaler tracks large trades on the prediction markets Polymarket and Kalshi, and Black Swan is its tail-risk radar. These eight tools are read only, and none can place orders, move money or access a trading account.